On a freshly provisioned CI machine, Oluwaseun's runner test exits at once, before any session is created. The log reads `FAIL: E2E_REPLY_DIR (/tmp/replies) does not exist. The Stop hook on the runner needs it.`

This is a deliberate early check in Claude Code's example test script for self-hosted environments, in public beta on Team and Enterprise plans. The script fails immediately when `CLAUDE_TEST_ENVIRONMENT_ID` (the `ccpool_...` ID) or `E2E_REPLY_DIR` is unset, or when that directory is missing:

```bash
: "${CLAUDE_TEST_ENVIRONMENT_ID:?set CLAUDE_TEST_ENVIRONMENT_ID to a ccpool_... id served by a runner on this host}"
: "${E2E_REPLY_DIR:?set E2E_REPLY_DIR to the directory the Stop hook on your test runner writes to, and export it to the runner process}"

[ -d "$E2E_REPLY_DIR" ] || {
  echo "FAIL: E2E_REPLY_DIR ($E2E_REPLY_DIR) does not exist. The Stop hook on the runner needs it." >&2
  exit 1
}
```

The Stop hook saves Claude's replies in that directory and does nothing without it. Oluwaseun creates the directory and exports the variable to both the script and the runner process.